Fourteen rounds at most, escalation at round 4, free conclusion from round 4, and waves of up to 4 queries rising to 10 describe an unconfigured run. Those numbers are MAX_ROUNDS = 14, ESC_ROUND = 4, MIN_ROUNDS = 4, WAVE = 4 and WAVE_DEEP = 10, joined by REFINE_STEPS = 2 and MAX_COMMIT = 9. All seven are defaults of `/math-proof:siege` in Claude Code's math-proof plugin, and naming any of them in the invoking message replaces its value.